**The `override` in the Claude Approvals starter policy**

`override` is a rule key in `.claude/approvals.yml` that lists other verdicts, each under a condition. The Claude Approvals starter policy uses one on its first rule, which otherwise asks for two people:

```yaml
override:
  - { if: "claude/code_review = pass", verdict: { claude: approves, seats: 1 } }
```

While `claude/code_review` reads `pass`, a single person is enough, that person can be the author, and Claude can approve. Changes under a `.claude/` directory still take two people, because a stricter rule also matches them.